# Troubleshooting: unexpected results from List Telemetry Destination Workspaces

These entries cover surprising output from the Claude API call `GET /v1/organizations/telemetry_destinations/{destination_id}/workspaces`, which reads the workspace list of a telemetry destination.

**The page comes back empty.** Check the destination's `workspaces.type`. A destination whose `workspaces.type` is `all` has no workspace list, so the endpoint has no entries to return and the page is empty. For such a destination an empty result is the expected behavior.

**A workspace that was archived still appears.** This is also expected. The list includes archived workspaces, so a count of its entries can be higher than the number of unarchived workspaces on it.

**Only 20 entries are returned.** Twenty is the default of the optional `limit` query parameter, which sets how many entries fit on a page. Raise `limit`, or fetch the pages that follow.

**A very large `limit` was meant to fetch everything at once.** The accepted range for `limit` is 1 to 1,000. A list longer than 1,000 entries always takes more than one request.

**The same entries arrive on every request.** A request without the `page` query parameter always asks for the first page. To advance, copy the `next_page` value from the previous response into `page`. That value is an opaque cursor, so a page number such as 2 is not what the parameter expects.

**A loop does not know when to finish.** The signal is `next_page`: it holds a cursor while more pages remain and is null on the last page.